With AWS credentials in `AWS_ACCESS_KEY_ID`, `AWS_SECRET_ACCESS_KEY` and `AWS_SESSION_TOKEN`, a region in `AWS_REGION` and a workspace ID in `ANTHROPIC_AWS_WORKSPACE_ID`, this command retrieves file metadata:

```bash
curl https://aws-external-anthropic.$AWS_REGION.api.aws/v1/files \
    -H 'anthropic-version: 2026-10-21' \
    --aws-sigv4 "aws:amz:$AWS_REGION:aws-external-anthropic" \
    --user "$AWS_ACCESS_KEY_ID:$AWS_SECRET_ACCESS_KEY" \
    -H "x-amz-security-token: $AWS_SESSION_TOKEN" \
    -H "anthropic-workspace-id: $ANTHROPIC_AWS_WORKSPACE_ID"
```

The region appears twice, in the hostname and in the `--aws-sigv4` string. This is the form that the beta Files API's List Files endpoint takes on Claude Platform on AWS.